**Q: Both identity providers are connected in our Claude parent org. Where do I attach them to the domain?**

Go to the **Domains** page and select the pencil icon in the **SSO sign-in at** column. Select each identity provider the domain should sign in through, clear any it should stop using, and select "Save".

After that, map the identity provider's groups to roles in each child organization's admin settings, under **User provisioning**. Turn on **Enable group mappings**, select + on a role, assign a group, and choose its identity provider.

This arrangement is called split domains, in beta for parent organizations enrolled in centralized management, on Enterprise plans and Claude Platform. The domain can't get a second identity provider while any organization uses JIT provisioning or while Microsoft Login is on for it.